**Troubleshooting: 400 and 404 errors from the Claude Messages API**

**A 400 error after switching to Claude Opus 5.6 or Claude Fable 5.2.** These two models require 30-day data retention, unlike Claude Sonnet 5.6, Haiku 5.5, Opus 5.5, Sonnet 5.5 and Haiku 4.5. The Claude API answers with a 400 error when a configuration does not satisfy the model-specific data retention requirements. Check those requirements if you have a zero data retention (ZDR) arrangement or work on a cloud platform. Some organizations qualify to use both models under ZDR.

**A 400 error when `messages` ends with an `assistant` message.** That final message is a prefill, meaning text you wrote for Claude to continue. Models other than Claude 4.5 and earlier reject it with a 400 error, so use an alternative: end `messages` with a `user` message and, for example, describe the format in the system prompt. Claude 4.5 and earlier models accept a prefill unless they are retired on your platform, in which case every request to them fails.

**A 400 error midway through a conversation that includes `thinking` blocks.** Look for code that edits `system`, `tools` or earlier messages between requests. On a model with preserved thinking, sending `thinking` blocks back after such an edit can trigger the error. Leave all three as they were first sent until the conversation ends.

**A 404 error with `error.details.error_code` equal to `thread_not_found`.** This concerns message threads, the beta feature in which the API keeps the conversation so that later requests send only new messages. Recover by sending the whole conversation again and starting a new thread. That requires your application to have kept its own copy of the conversation.